A full path is what the SDK needs when your self-hosted Claude Managed Agents (beta) worker uses a folder in the home directory, as on macOS with `~/workspace`. Run `echo ~/workspace`, copy the output, and substitute it in the Python constructor:

```python
worker = EnvironmentWorker(
    client,
    environment_id=environment_id,
    environment_key=environment_key,
    workdir="/workspace",  # replace with the output of: echo ~/workspace
)
```

Writing the tilde form in `workdir` is the mistake to avoid, since the SDK doesn't expand `~`.